An executor model's spending can drop when it has an advisor model to consult, without dropping far enough to cover the consultations. In August 2026, one executor spent $1.26 USD less per attempt than it did alone at its default effort, while consultations cost $2.47 USD, so the saving offset about half of them. At $6.21 USD per attempt, the configuration led on accuracy at the time. It combined Claude Opus 5 with a pre-release Claude Fable 5.1 advisor on Anthropic's internal agentic-coding benchmark.